**I've built a lot of integrations, and a small mapping layer between two steps is usually harmless. Why does the breakdown-to-next-report skill in Claude for Manufacturing forbid one?**

The production report already has a source of downtime: it reads events from the MES or historian export. A record produced by `breakdown-diagnosis` is meant to be one more row in that same log, not a second feed arriving beside it. Had the diagnosis record a different shape, `daily-production-report` would need to reconcile the two. The skill's argument is that reconciling two sources of downtime is precisely how a stoppage ends up counted twice or dropped. Keeping the shapes identical removes the need for that step, so the handoff carries no transformation.